**Debugging Linked billing with cURL. Which token do I use, and can I put it in my shell profile?**

Use your operator service account's access token, held in `ANTHROPIC_AUTH_TOKEN`. That is the credential for cURL requests to the Claude API in Linked billing, the beta feature in which your back end calls as that service account and bills a customer's Claude organization.

Leave it out of a shell profile if you also run SDK or CLI code from that shell. Such code authenticates through federation settings, and `ANTHROPIC_AUTH_TOKEN` takes priority over federation, as does `ANTHROPIC_API_KEY`. Set the variable only where the cURL requests run, for instance in a dedicated terminal session, and keep it unset everywhere that relies on federation.